**Q: I've been working on stream handling and assumed every content block from the Claude API starts empty and gets filled in by deltas. Safe assumption?**

A: No. The Claude SDKs' shared rules in the anthropic-sdk-rust CLAUDE.md point out that not every block has deltas. Some arrive complete in `content_block_start`: `redacted_thinking` blocks, server-tool results and MCP tool results are the listed cases. Others arrive as a placeholder plus one delta, which is how compaction works. New block types also keep appearing. For these reasons the rule for SDK code is to default to passing a whole block through.